Batch mode does not exist for Claude Managed Agents sessions. A session holds state and interacts with the developer as it goes, so the Batch API discount, a Messages API pricing modifier, is unavailable to it. The Batch API is still useful elsewhere in the same application: tasks that are not time-sensitive and that run outside a Managed Agents session can be sent through it to reduce cost.